**Q: I'm on Pro, the entry plan as far as I can tell. Do I have to upgrade to run Claude Code sessions in the cloud, schedule tasks there, or use Artifacts?**

You can stay on Pro. Claude Code's cloud sessions, cloud scheduled tasks, and Artifacts are available on all five subscription plans: Pro, Max, Ultra, Team, and Enterprise.

The only plan-specific condition among the three concerns Enterprise, where cloud sessions require a seat that includes Claude Code. An Enterprise user who can't start a cloud session should check the seat type first. Separately, Enterprise organizations with the HIPAA configuration applied have some plan features turned off.

This plan availability holds when you sign in to Claude Code with your claude.ai account. It doesn't describe sessions that authenticate through a cloud provider or an Anthropic Console API key.